How can a developer at a theater ticketing company be sure that the authority file an administrator uploads is the same one he created? He has been comparing file sizes over chat, which proves little.

For an MCP tunnel in Claude Enterprise that uses your own certificates, the value to compare is the SHA-256 fingerprint of the certificate authority (CA) certificate. With OpenSSL 3, he runs this from the directory that holds `ca.crt`:

```bash
openssl x509 -in ca.crt -noout -fingerprint -sha256 | cut -d= -f2 | tr -d : | tr A-F a-f
```

The pipeline keeps the part after the equals sign, removes the colons, and lowercases the letters. He compares the result with the full fingerprint that an Owner copies from the CA's row under **Certificates** on the tunnel's page.